**Which skill in the Automations.app Instagram plugin handles how-to content?**

That is `instagram-educational-post`, one of the 12 skills in the Instagram Posts Skills - Automations.app plugin on the Claude marketplace. Its listing says it designs a practical Instagram tutorial, explainer, checklist or tip carousel, and that it uses credible source material and clear examples to do so. A step-by-step guide or a set of quick tips spread across slides fits the formats it names. The plugin has a separate skill, `instagram-carousel-storyboard`, for planning or revising a static-image carousel's sequence and slide copy.